The relation recall reported by the knowledge graph evaluation in Anthropic's claude-cookbooks repository is an upper bound. The scoring ignores predicate wording, which is the label on the link between two entities, and checks only that the endpoints match a gold pair. As a result, the figure shows whether the extractor found the right connections. It does not show whether those connections were labeled correctly.